In the Claude Agent SDK for TypeScript, `canUseTool` is a callback passed in the `query()` options. It receives a tool name and that tool's input. When the name is `"AskUserQuestion"`, Claude is asking the user a clarifying question, so the callback hands the input to a dedicated handler. Here `handleAskUserQuestion` is the application's own function for showing the questions and returning the answers.

```typescript
canUseTool: async (toolName, input) => {
  if (toolName === "AskUserQuestion") {
    return handleAskUserQuestion(input);
  }
  return { behavior: "allow", updatedInput: input };
}
```

The last line approves every other tool call that reaches the callback. That blanket approval is only there for the example.